A drone-survey business wires its agent's site notes into an automation tool that can only send raw HTTP requests. The developer needs URLs for reading a note, changing it and adding one.

Claude Managed Agents memory stores (beta) use two paths for this. The path ending in a memory ID addresses a single memory, and the collection path takes new ones:

```
GET  /v1/memory_stores/{memory_store_id}/memories/{memory_id}
POST /v1/memory_stores/{memory_store_id}/memories/{memory_id}
POST /v1/memory_stores/{memory_store_id}/memories
```

The `GET` returns the latest version with its full content. A `POST` to the same path updates that memory. A `POST` to the collection creates a memory and doesn't overwrite. On the Claude API, these calls use the `agent-memory-2026-07-22` beta header, and adding `managed-agents-2026-04-01` alongside it returns a `400` error. On Amazon Bedrock, send `managed-agents-2026-04-01` instead.